**Writing a pre-flight validator for requests to `claude-sonnet-5-5`. Which settings get a call rejected outright?**

Have the validator check for four settings, each of which makes Claude Sonnet 5.5 return a 400 error. Three are the sampling parameters `temperature`, `top_p`, and `top_k`. Setting any one of them fails the request, so strip these fields out entirely.

The fourth is a thinking type of `"disabled"`. Adaptive thinking, where the model decides how much to think, is on by default for Claude Sonnet 5.5. If a caller's aim was to skip up-front thinking, rewrite the field to the lowest setting and keep effort at `high` or below:

```
thinking: {type: "between_tools"}
```